Last Tuesday, property manager Alonso asked Claude on his iPhone to schedule a plumber's visit and set a follow-up reminder. Now he can't recall what was actually done, and he has started keeping a paper log of such requests.

The conversation already holds that record. In the Claude iOS app, Claude takes actions in apps such as Calendar, Reminders or Maps by using tools, meaning the connections through which it acts outside the chat text. That tool use is preserved in the conversation history in the same way as any other tool use. Alonso can reopen Tuesday's conversation and see where Claude used the calendar and reminder tools. Calendar and Reminders integration is supported on all Claude plans, while Team and Enterprise members can't access the location tool at this time.